**Similar part or new revision: which path step 7 takes**

Two quoting situations look alike but are handled differently in the `rfq-to-quote` skill of Claude for Manufacturing, Anthropic's plugin for plant work. Suppose a customer sends a later revision of something the plant has made before. Step 7, which builds an internal estimating model, treats it as path C2 and builds from the drawing. Suppose instead the line has a drawing and points to another part entirely, one with a model on file, as the place to begin. Adapting that other part's model is what the skill calls Path B.